**The two application duties around a risky step**

A risky step, in a Claude Messages API application with async tools, is something like a deploy, refund or payment that needs an approval or check first. Async tools let Claude go on working while a slow call is marked `"running"`. The application therefore has two duties. First, it refuses the risky call until its own records show that the approval or check passed. Second, it takes the step's values, such as a payee, from its own records.